# `Permission to use Monitor has been denied`

The full Claude Code message reads:

```
Permission to use Monitor has been denied: it runs code as Bash does, and a rule denies Bash.
```

It means that the Monitor tool was blocked by a permission rule written for Bash. The message gives its own reasoning: Monitor runs code as Bash does, so a rule that denies Bash can stop Monitor as well.